**Q: In an Agent Skill, where do the actual instructions go? Should I cram them into `description`?**

No, they go in the body of the `SKILL.md` file, which is everything below the frontmatter (the block between `---` lines that holds `name` and `description`). The body contains the instructions that the agent follows when the skill activates. The `description` has a different job: telling the agent when to use the skill.

In a `roll-dice` skill, the body begins like this:

````markdown
To roll a die, use the following command that generates a random number from 1
to the given number of sides:

```bash
echo $((RANDOM % <sides> + 1))
```
````

Once a user's request activates the skill, the agent follows that text and substitutes the number of sides from the request for `<sides>`.